Executive Order 51 in Virginia mandates that all state agencies use "agentic AI regulatory review." According to Anthropic's November 2025 article on YC startups building with Claude Code, Virginia's governor signed it because he was so impressed by the work of Vulcan Technologies, the YC S25 company whose first product prototype had been built for the governor's office.